# Worked example: following events through a new transparency log

Consider an organization that has just had Access Transparency enabled on Claude Platform. This example traces how its transparency log (beta, read through the Compliance API) comes into being and how tampering would surface. The counts are illustrative.

**Stage 1: no log.** No Access Transparency event has been recorded since enablement. Any transparency log endpoint the team calls returns `404`, because the log is created only when the first such event is recorded.

**Stage 2: entries arrive.** Each event that becomes eligible for the Activity Feed is serialized deterministically from its documented fields into a leaf. The leaf is appended to the log, and only after that does the feed serve the event. Suppose the log now holds three leaves. Positions start at zero, so the event in the third position shows `transparency_log_leaf_index` equal to 2.

**Stage 3: verification.** The index tells the team where to look and nothing more. They verify an inclusion proof for that event against a checkpoint, the operator-signed statement that commits to all entries through a Merkle tree hash. Success means the event's leaf fields are exactly the bytes Anthropic committed. They save the size-3 checkpoint.

**Stage 4: a later run.** The log has grown to five leaves, and the team checks the new checkpoint against the saved one.

| What happened in between | Result |
|---|---|
| Two leaves appended | Passes |
| Leaf 1 deleted or rewritten | Fails |
| An event inserted among leaves 0 to 2 | Fails |
| A different history served | Fails |

Detection works because the team kept a checkpoint covering those three entries. Certificate Transparency and the Go module checksum database make their records tamper-evident with this same technique.